Structural engineers ask an agent to check footbridge designs, and the agent calls a load simulator through an MCP tool. Small spans come back in a minute. Long spans need about nine minutes, and the agent never receives those results.

On a self-hosted Claude Managed Agents server, one MCP tool call gets 4 minutes by default before the server gives it up. The setting is `limits.mcp_call_timeout`, its environment variable is `CMA_LIMITS__MCP_CALL_TIMEOUT`, and its default is `4m`. A value such as `limits.mcp_call_timeout: 12m` leaves room for the long simulations.

With Docker Compose, the developer edits `compose.config.yaml` and then runs these commands from the directory that holds the file:

```bash
docker compose restart cma-server
docker compose ps cma-server
```

The second command should show `healthy`. The check matters because the restart succeeds even if the server can't start.